**My runbook for fixing a Claude Enterprise MCP tunnel's domain or ID marks the whole credential cleanup as optional. Is that accurate?**

No, one part is mandatory. An Owner (Owner or Primary Owner) revokes the setup tokens that you got for the correct tunnel in every case, apart from any that are already revoked.

Two other steps are conditional: comparing certificate authority (CA) fingerprints, and revoking tokens and the CA on the wrong tunnel. Skip both unless a second tunnel is involved, meaning that your install or an added host used its ID or tokens, setup ran for it, or it lists your CA. Mark the setup token step "always" in the runbook.

Research preview tunnels need release 3.0.0 or later for these instructions to apply.